**Got `end_turn` with no `wait` call, and the async job is still going. What do I reply to?**

Nothing yet, because there's no wait call to answer. With async tools on the Claude API, a custom tool call answered with `"status": "running"` stays open after Claude ends its turn. Wait until one of the running calls has a result, then send a `user` message with the late results:

```json
{
  "role": "user",
  "content": [
    { "type": "tool_result", "tool_use_id": "toolu_01", "content": "Job 12 finished: the backup is complete." }
  ]
}
```

Claude's response can call tools or end the turn again, so handle both. Although the message has the `user` role, don't count it as the user's approval of a risky call such as a deploy or a payment. Enforce approvals in your own code.